**I administer our LiteLLM proxy but not the apps behind it. Can I fix Claude thinking timeouts from my side?**

*Several teams call it with OpenAI-format requests, and I'd prefer not to chase each one.*

Yes. In the LiteLLM proxy's configuration file, set `sse_keepalive_ping_interval_seconds` to `15` under `litellm_settings`. That's the option that lives on the proxy.

The timeouts happen because LiteLLM's OpenAI-format routes, such as `/chat/completions`, drop the empty events that the Claude API sends to keep a stream open while Claude thinks. Three fixes exist, and you need only one:

* Raise the client's timeout.
* Call LiteLLM's `/v1/messages` route.
* Set the keepalive value above on the proxy.

The first two change the calling apps, so the proxy setting fits your role best.